**Q: An old script of ours relies on object ACLs and plain HTTP. Will the EFS storage bucket tolerate that? What other protections come preconfigured?**

Both habits conflict with the bucket's settings. The setup file for customer-owned storage on Amazon S3 in Enterprise Frontier Safeguards (EFS, in beta) turns ACLs off with `BucketOwnerEnforced`, and its bucket policy refuses any request that doesn't use TLS. Public access is blocked as well.

For protection against deletion, the file turns versioning on, and the bucket policy denies permanent deletes of object versions under the `slab/` prefix. S3 Object Lock stays off.